Wanting to save typing, an admin named Anil lists a single starred pattern for his Google Cloud connection and assumes it takes in the whole domain, bare name included.

In the allowed hosts of a Google Cloud connection made through Claude Tag's **Federated agent access**, a wildcard such as `*.googleapis.com` covers every subdomain but not `googleapis.com` itself. Anil's pattern matches any host under that domain and leaves the bare name out.

The breadth matters when he adds another Google Cloud identity to the same bundle. Claude uses the first connection in a bundle whose hosts match a request, so any subdomain of `googleapis.com` on the new connection overlaps with the wildcard, and the **Connect a Google Cloud identity** dialog won't connect until the overlap is gone. He can narrow the existing **Allowed hosts** in its **Edit connection** dialog or choose another bundle.